**Q: Schemas and business logic change all the time. How does Anthropic stop that from breaking things for its analytics agents?**

Colocation is the main defense that Anthropic's data team described in its June 2026 article on self-service analytics with Claude. Nearly all of the team's data code lives in a single repo: modeling, the semantic layer (the compiled metric and dimension definitions), reference docs and canonical dashboard definitions. CI checks in that repo protect integrity across those layers. When a modeling change would break a downstream dashboard or invalidate a documented metric, CI flags it, and the fix ships in the same PR as the change that caused it.